"Plan a three-day retreat for 80 people, then rewrite the agenda in a lighter tone." Requests like this arrive all day at an event-planning app built on Claude. Its developer keeps safety data in a company-held bucket under a company-held key and hoped one blanket setup would cover every corporate client.

For Enterprise Frontier Safeguards (EFS), in beta for customer traffic, the deciding question is "Can end users send open-ended prompts and get open-ended output?" The test in "Promptable and non-promptable offerings" settles it, and answering yes makes the app promptable.

Promptable plus a platform-held key and bucket means that every client must be eligible for EFS. The developer onboards each one by getting its user profile approved. That profile is the API record whose ID travels with each request, so Anthropic can tell one client's traffic from another's.